The Windows message loop is marked critical in the Zoom plugin's Video SDK session join example, which states that without it "callbacks will NEVER fire!" The loop drains pending messages, stops on `WM_QUIT`, and sleeps 10 milliseconds per pass to avoid busy-waiting. `g_exit` is a global flag that ends it.

```cpp
MSG msg;
while (!g_exit) {
    while (PeekMessage(&msg, NULL, 0, 0, PM_REMOVE)) {
        if (msg.message == WM_QUIT) {
            g_exit = true;
            break;
        }
        TranslateMessage(&msg);
        DispatchMessage(&msg);
    }
    std::this_thread::sleep_for(std::chrono::milliseconds(10));
}
```